**When the Claude API can't confirm who is changing a key**

A change to an API key is refused if the Claude API is unable to confirm that the request came from the caller's organization. The first step is to retry, since repeating the identical request is safe. Should it keep failing, Anthropic support needs the response's `request_id`. This situation is reported with HTTP status 403 and the error code `api_key_requester_unconfirmed`.